**Offering only your own subagents in the Agent SDK or non-interactive Claude Code**

An Agent SDK application or a non-interactive Claude Code run may need Claude to delegate only to subagents that you defined, with none of the built-in types present. Subagents are specialized AI assistants that handle delegated tasks in their own context windows. In those two settings, one environment variable removes every built-in type:

```text
CLAUDE_AGENT_SDK_DISABLE_BUILTIN_AGENTS=1
```